**Determinism in the `zoom-general` router**

The routing reference of the `zoom-general` skill, part of the partner-built Zoom plugin in anthropics/knowledge-work-plugins, expects routing to be deterministic. The same normalized prompt should produce the same routing decision. In the TypeScript example router, the query is lowercased and checked against fixed keyword lists before a skill is chosen:

```ts
const hasAny = (q: string, words: string[]): boolean => words.some((w) => q.includes(w));

// inside detectSignals(rawQuery: string)
const q = rawQuery.toLowerCase();
```